`skills` is an optional array on the agent object in Claude Managed Agents, the persisted configuration that sessions reference by ID. Its entries are skill references, and the array accepts at most 500 of them. Like the agent's other settings, it is a top-level field, and an agent can be created with it left out entirely.